A travel-booking chat service saves each conversation in a database. When the history is loaded again, object keys come out in a different order and the whitespace is gone. An engineer notices this and starts writing a layer that stores raw request bytes, so that the thinking blocks from Claude Sonnet 5.6 will still be accepted by the Claude API.

He can drop that layer. Claude Sonnet 5.6 has preserved thinking, so the API runs a prefix check on returned thinking blocks: `system`, `tools`, and earlier messages must be unchanged since each block was produced. The API makes that comparison on parsed JSON, not on its text. Reordered keys and different formatting therefore don't count as a change. The content itself is what has to survive storage. Editing an earlier message, or one word of a tool description, still fails the check.